Subagents that collaborate on one order while browsing different sites need two scopes at once: a common cart and private browsers. Model Context Protocol (MCP) sessions offer only two arrangements. In the first, every subagent uses the parent's session, so the cart is common but the single browser gets clobbered. In the second, each subagent has a session of its own, so browsers stay apart but the carts are split too. SEP-2567 (created 2026-03-11), the proposal for sessionless MCP, uses this orchestrator scenario to show that one session boundary cannot serve state with differing scopes.